**Q: Our bootstrap server gives each person their own inference key. What do I put in the stand-in Claude Desktop profile during an outage? And can I skip the plugin marketplaces to save time?**

Create a temporary credential for the profile, which is the one you deploy with `bootstrapEnabled` set to `false` while the server is unavailable. Leave out other credentials and identifiers that belong to one user, such as a personal token for an MCP server. Revoke the temporary credential after devices return to your server.

Don't skip the marketplaces. Copy every `allowedPluginMarketplaces` entry that your server sends, because Claude Desktop uninstalls the plugins of any marketplace that the profile leaves out.